Asking for less thinking is one way to steer adaptive thinking on the Claude API, where Claude decides per request how much to reason. A user message can end with `Answer directly without deliberating.`, for example. The risk is lower answer quality on tasks that need the reasoning. Claude Sonnet 5.6 shows a concrete case, since a request for a direct answer can cause that model to make mistakes in multistep calculations.